**I got the offer package just how I like it in Claude Cowork. Can I save this so I don't have to explain my preferences again?**

Turn the task into a skill of your own. First tell Claude your rules for the task, such as your email tone and your branded deck layout. Then, in the same task, prompt:

```
Make what we've done in this task so far into a skill called /offer-package.
```

Review the skill Claude produces, and save it if Claude hasn't already done so. It takes a few minutes of conversation, and from then on `/offer-package` runs in Claude Cowork with your standards.